An offboarding checklist that only removes a contractor's Google Cloud access leaves that contractor's recurring agent jobs running. Each scheduled deployment the person created keeps starting sessions until someone explicitly pauses or archives it. This applies to Claude Managed Agents (beta) on Claude Models on Google Cloud (Anthropic managed), where revoking the creator's access has no stopping effect on a deployment.